**Briefing: Zoom API Rate Limits in the Zoom Plugin's Meeting-Automation Guide**

Code that schedules Zoom meetings automatically faces limits on two time scales, according to the meeting-automation guide in the partner-built Zoom plugin for Claude (anthropics/knowledge-work-plugins).

*The daily limit.* Creating or updating meetings through the Zoom REST API is listed at 100 per user per day.

*The per-second limits.* These vary with the category of call, Light or Heavy, and with the Zoom plan, Pro or Business+. On Pro, the guide gives 30 Light calls per second and 10 Heavy calls per second. On Business+, the figures rise to 80 per second for Light calls and 40 per second for Heavy calls.

*The suggested control.* To pace traffic from the client side, the guide turns to `bottleneck`, a JavaScript library used for rate limiting:

```javascript
const Bottleneck = require('bottleneck');

const limiter = new Bottleneck({
  minTime: 100,  // 10 requests per second max
  maxConcurrent: 5
});

const createMeetingLimited = limiter.wrap(createMeeting);
```

Two options configure the limiter. Setting `minTime` to 100 holds traffic to at most 10 requests per second, and `maxConcurrent` is set to 5. A ceiling of 10 per second matches the lowest per-second figure the guide lists, the one for Heavy calls on Pro.

*How the limiter is applied.* The last line passes an existing API function, here `createMeeting`, to `limiter.wrap`. The return value, stored as `createMeetingLimited`, is a rate-limited version of the meeting-creation call, and application code calls it in place of the original.

For further detail, the guide points to Zoom's own page at https://developers.zoom.us/docs/api/rest/rate-limits/.